Looking up a company or searching for contacts during private-market research in Claude is done with `grasp_get_company` and `grasp_search_contacts`. Checking on a job or cancelling it uses `grasp_check_job_status` and `grasp_cancel_job`, while documentation is read through `grasp_read_docs`. All five tools are part of the tool list that the Claude marketplace shows for the Grasp connector.